**I assumed every tool call in Claude Managed Agents shows up as `agent.tool_use`. My MCP calls never hit that branch, though. What am I missing?**

`agent.tool_use` covers only the prebuilt agent tools, such as bash and file operations. Claude Managed Agents (beta) gives each kind of tool its own pair of events:

| Kind of tool | Call event | Result event |
| --- | --- | --- |
| Prebuilt (bash, file operations and so on) | `agent.tool_use` | `agent.tool_result` |
| MCP server tool | `agent.mcp_tool_use` | `agent.mcp_tool_result` |
| Your custom tool | `agent.custom_tool_use` | `user.custom_tool_result` |

Add a branch for `agent.mcp_tool_use` to catch your MCP calls. The custom tool row works differently from the other two, since its result is a user event: when the agent calls your tool and the call is allowed, you send `user.custom_tool_result`.